**Is it fine to run my queue monitor on the worker machine?**

*I wrote a little script that checks queue stats and stops stuck work for our self-hosted Claude Managed Agents environment. The easiest place for it is the box where the worker already lives. I'd just export `ANTHROPIC_API_KEY` there. Any reason not to?*

There is a strong one: setting `ANTHROPIC_API_KEY` on the worker host exposes an organization-scoped credential to the agent's tool calls. With a self-hosted sandbox, bash, file operations and code run on infrastructure you control, so the agent is executing in that place. The work `stats` and `stop` endpoints are control-plane calls (beta header `managed-agents-2026-04-01`) that need `x-api-key` authentication, so run your script from outside the worker host and keep the key there.